An analyst building a deck generator for his team keeps seeing charts collide with slide titles, and he realizes he never measured where the template's fixed boxes sit. The ppt-template-creator skill from Anthropic's anthropics/financial-services repository marks extracting precise placeholder positions as critical, because those positions determine the boundaries of the content area. Placeholders are the preset boxes on a layout, such as title or body. Its analysis code uses python-pptx to open the file, walk every layout and read each placeholder:

```python
from pptx import Presentation

prs = Presentation(template_path)
for idx, layout in enumerate(prs.slide_layouts):
    for ph in layout.placeholders:
        try:
            ph_idx = ph.placeholder_format.idx
            ph_type = ph.placeholder_format.type
            left = ph.left / 914400
            top = ph.top / 914400
            width = ph.width / 914400
            height = ph.height / 914400
        except:
            pass
```

He gets an index, a type and a full rectangle for each box.